A backend developer works with Claude Code and wants it to follow a repeatable routine. One routine she hopes to get ready-made. Another is particular to her project, and she would like it stored alongside the code itself.

Skills, which teach Claude repeatable workflows tailored to how someone works, reach Claude Code by two routes, as Anthropic laid out on December 18, 2025. The first is to install them from the plugin directory, which suits the ready-made routine. The second is to check skills into her repository, which suits the project-specific one. These routes differ from those of other Claude products: the Claude apps enable skills in Settings > Capabilities > Skills, and the Claude Developer Platform uses the `/v1/skills` endpoint.